**When analyzing a template for ppt-template-creator, it's enough to write down where the title and the body text go, isn't it?**

Not quite. The ppt-template-creator skill in Anthropic's anthropics/financial-services repository names four key measurements to document when a PowerPoint template is analyzed. The first is the title position, meaning where the title placeholder sits. The second is the location of the subtitle or description line. The third is the footer placeholders, where footers and sources appear. The fourth is the content area, which the skill defines as the space between the subtitle and the footer. Noting only the title and body would leave out the subtitle and footer positions, and those are the two elements that frame the content area from above and below.